**Finding where a FHIR transaction stored its new resources**

After a transaction succeeds, a client can learn each new resource's address and version from the reply. In the example of Anthropic's `fhir-developer` skill (Claude for Healthcare plugin), the overall HTTP status is 200 OK, while each created resource reports `201 Created`, a `location` that includes the version, and a weak `etag`, next to its `fullUrl` on the server. The Bundle that delivers these entries has the type `transaction-response`.

```json
{
  "fullUrl": "https://fhir.example.org/Observation/456",
  "response": {
    "status": "201 Created",
    "location": "Observation/456/_history/1",
    "etag": "W/\"1\""
  }
}
```